**Q: Our network blocks SSH, and security wants to block `api.github.com` too. Will Claude Code plugins still install?**

Plugin cloning depends on `github.com`. Claude Code clones GitHub-hosted plugin marketplaces and plugins, including the official Anthropic marketplace, from that host over HTTPS or SSH. With SSH blocked, make it clone GitHub `owner/repo` sources over HTTPS only:

```bash
export CLAUDE_CODE_PLUGIN_PREFER_HTTPS=1
```

`api.github.com` is a separate, optional host. It serves PR review status and auto mode's repository visibility check for `github.com` repositories. If security blocks it, Claude Code runs without those two checks.